When an agent needs tools that come from an outside provider, beyond shell commands, sandbox files and the web, Claude Managed Agents reaches them through MCP servers. Claude Managed Agents is Anthropic's beta harness for running Claude as an autonomous agent. A developer specifies the MCP servers while defining the agent, which is the same step that sets its model, system prompt, tools and skills.